Charge history from a payments connector such as PayPal, Square or Stripe shows totals per customer and no line detail, so the breakdown into lines must come from the owner. In Anthropic's small-business plugin, the proposal-builder skill turns to that history when no ledger is connected. With MYOB, NetSuite, QuickBooks, Xero or Zoho Books connected, it pulls line-level invoices as comparable past jobs. It also accepts earlier proposals kept in Drive or M365, price lists or rate cards that the owner uploads, and whatever the owner pastes in.